Some steps have to happen at an exact moment, for example ahead of every commit or following each file edit. In Claude Code, a line in the CLAUDE.md instruction file can't guarantee that, because Claude treats the file as context and not as enforced configuration. The step should instead be a shell command tied to a fixed lifecycle event, running no matter what Claude chooses. Claude Code calls this mechanism a hook.